Capture-and-resume is the strategy for recovering a Claude Messages API stream that broke off because of a network issue, a timeout or another error. On Claude 4.6 and later models it has three steps. First, save all content that arrived successfully before the error. Second, send a new API request whose user message contains that partial response and tells the model to continue. Third, resume streaming and receive the rest of the response from the point of interruption. Streams that use structured outputs or strict tools are excluded and must be sent again.